Before approving a new plugin for his team, a partner operations analyst wants to see which tools it exposes, and he is especially interested in those that deal with accounts and the directory of partners. The EULER plugin in the Claude marketplace lists 24 tools in total. Seven of them concern accounts and partners:

- `list_accounts`
- `partner_directory_search`
- `partner_directory_manage`
- `partner_directory_profiles`
- `partners`
- `partner_access_diagnosis`
- `partner_artifacts`

Three of these share the `partner_directory_` prefix, with names ending in search, manage and profiles. The listing gives the tools by name only, so the analyst reads their scope from those names. The other 17 EULER tools have names pointing to referrals, deals, charges, invoices, commissions, contacts, portal invitations, flows and quizzes.